The incremental export pattern recommended for the Compliance API (Claude Enterprise) is built on List chats with `order_by=updated_at` and no `user_ids[]`. Page through to the end, store the `last_id` of the final page, and send that value as `after_id` when the next run begins. Users never have to be enumerated. Every run returns chats created since the previous one, along with older chats that have received a message, moved into or out of a project, or been deleted in claude.ai in the meantime.